The Sumble plugin, according to its listing in the Claude marketplace, shows three things about an organization: what technologies it uses, who works there and what roles it is hiring for. Sumble's listing adds that users can explore team structures, reporting lines and active initiatives inside their target accounts, meaning the companies that they have chosen to research.